**Controlling the no-plugin baseline in Claude Code evals**

A plugin eval report can show the difference between sessions that load the plugin and baseline sessions that don't. By default, no single mode applies to the whole suite, because the choice is made case by case. To state the mode on the command line, give either `with-without` or `none` to the `--ablation` option of `claude plugin eval`, supported in Claude Code v2.1.269 and later:

```bash
claude plugin eval --ablation none
```